A yoga instructor's developer has built a Zoom app that places a small web panel showing the current pose over the meeting view. When the class moves to the closing stretch, the panel has to disappear while everything else the app drew stays in place.

The Zoom Apps SDK (`@zoom/appssdk`) handles this with `clearWebView(options)`, one of its Layers APIs. The API reference in the zoom-apps-sdk skill of the Zoom plugin (GitHub repository anthropics/knowledge-work-plugins) documents it. The method takes a `webviewId`, the same kind of identifier that `drawWebView(options)` receives when the panel is drawn:

```javascript
await zoomSdk.drawWebView({ webviewId: 'my-view', x: 0, y: 0, width: 400, height: 300, zIndex: 2 });
```

To remove that panel, the developer passes its identifier:

```javascript
await zoomSdk.clearWebView({ webviewId: 'my-view' });
```

Drawn participants and images have their own clearing methods, `clearParticipant(options)` and `clearImage(options)`.